**Does the plugin marketplace repo validator have any errors of its own, or can my handler stick to the usual HTTP errors?**

It has one to add. Validate Plugin Marketplace Repository (`POST /v1/organizations/plugin_marketplaces/validate_repository`, in the Plugins API for Claude Enterprise organizations) can return the general HTTP errors that any method can, and it can also return HTTP 403 with the code `sandbox_egress_restricted`. That code appears in the response body as the value of `error.details.error_code`, so read that field on a 403 to identify it. Keep this path separate from validation failures in your handler: a missing or private repository produces a report with `valid: false` and no error.